**floor-schematic.md**

`reference/floor-schematic.md` is a reference file of the `daily-production-report` skill in the Claude for Manufacturing plugin. The skill loads it at step 9a, and it covers setting up and drawing the floor view, a schematic of the plant with machine figures placed on it. The layout record it reads and writes is defined in `shared/contracts/floor-layout.md`. For house style it follows the *Floor schematic* component of `shared/artifact-style.md`.